Pushing a tag, deleting a branch, writing a check run, approving a pull request, and altering statuses, rulesets, or branch protection have something in common: Anthropic's service turns each of them down when the request comes from a PR Steward session acting as its GitHub App. PR Steward is the agent that works on a team's open GitHub pull requests, and these refusals apply in an Anthropic-hosted environment.